The finance lead at a company running a code-review bot asks why reported input usage exceeds the forecast. The developer's estimate added up the system prompt, the diffs and the tool results. It left out Claude's earlier reasoning on the assumption that cached reasoning no longer counts.

On the Claude API it does count. When thinking is combined with prompt caching, thinking blocks (the reasoning content in previous assistant turns) get cached with the surrounding request content, commonly when they are passed back during tool use. Whenever they are read from the cache, usage metrics count them as input tokens.

The forecast and any token budget for the bot need to include them. Measuring real requests helps: total input is the sum of `cache_read_input_tokens`, `cache_creation_input_tokens` and `input_tokens` in the response's `usage` object, where the first field reports tokens retrieved from the cache.